The seen-ID check in a Claude Managed Agents reconnect loop wraps one thing: the call to `handle()`, your event handler. Terminal checks sit outside it and run for duplicates too. Were duplicates dismissed with `continue`, a terminal event already read from history would bypass both breaks and the loop would never exit. The TypeScript shape, with `seenEventIds` holding handled IDs:

```ts
for await (const event of stream) {
  if (!('id' in event)) continue
  if (!seenEventIds.has(event.id)) {
    seenEventIds.add(event.id)
    handle(event)
  }
  if (event.type === 'session.status_terminated') break
  if (event.type === 'session.status_idle' && event.stop_reason.type !== 'requires_action') break
}
```